**Plugins API question: newest version equals the version the member is running, yes?**

You can't assume that now for member-owned plugins that sync from Git. Under a change dated January 7, 2027, a Git-synced update to such a plugin can wait for its content scan, and during that wait the member stays on the version they already have. The newest version and the served version (the one the member actually gets) can therefore differ. Two kinds of Plugins API code need updating: code that treats the newest version as the served one, and code that looks in the plugin's scan result to find failed updates. The rollout reaches organizations gradually, so you may not see the behavior in yours yet.